Beatrix works with feature-flag fetching turned off in Claude Code, and she links each project's `.claude` directory to a shared dotfiles folder. When she asks Claude to keep a recurring lint check across sessions, she gets an error.

With feature-flag fetching off, Claude Code stores a scheduled task you asked to keep across sessions in a file inside the project:

```text
.claude/scheduled_tasks.json
```

If the `.claude` directory or that file is a symlink, Claude Code returns an error. Beatrix's linked directory is the cause, so saving the task needs a project where neither path is a symlink.

A related point affects her branch workflow. To run a saved task in another folder, such as a new worktree, she has to create the task again in that folder.